**Troubleshooting: a web search control is missing in Claude**

Web search lets Claude consult the internet for current information. When the option or a related setting can't be found, check these causes.

**You can't use web search on a Team or Enterprise plan account.**
The feature may not be enabled for the workspace yet. That step belongs to an Owner or Primary Owner, who enables web search for the whole workspace under Organization settings > Capabilities. Afterward, any member can select "Web search" from the "+" button in the lower left corner of the chat window when starting a chat, and can toggle it off for chats that have no use for it.

**The toggle doesn't exist in your interface.**
If you have the new Claude experience, this is expected. That experience comes without a web search toggle, and Claude goes to the web when a search helps.

**You aren't sure your model supports it.**
Compare the selected model with the supported list: Haiku 4.5 and Haiku 5.5; Sonnet 4.6, Sonnet 5 and Sonnet 5.5; Opus 4.6, Opus 4.7, Opus 4.8, Opus 5 and Opus 5.5; Fable 5, Fable 5.1 and Fable 5.2.

**You can't find a setting for image search.**
No such setting exists, and none is needed. With web search enabled, Claude can search for images and display them in the conversation alongside its text, for example when you ask for photos of a product.